# Worked example: two worktrees and a migration in Claude Code

Dana has two Claude Code sessions on her Mac, both on v2.1.236, working one repository in separate worktrees. One runs a long database migration, and the other edits the payments API. Both are past v2.1.224, the macOS and Linux minimum for cross-session messaging (native Windows needs v2.1.234), and both meet the provider requirements.

From the payments session she types:

```text
Ask the session running in my other terminal whether the migration finished
```

She calls no tool. Claude finds the target with `ListAgents`, writes the message in its own words, and sends it with `SendMessage`.

The migration session is mid-turn, so once the message is delivered its Claude reads it between tool calls. Had that session been idle, Claude Code would have started a new turn with the message.

Because the migration is still running and both sessions share a machine, Dana can have Claude request a single notice for when that session next goes idle or exits (v2.1.236 or later in both):

```text
Tell me when the migration session finishes what it's working on
```

Later the migration renames a column that the payments code uses. Claude can send that finding across unprompted, just as it can tell a parallel worktree what landed or reach a session on another machine or in the cloud.

Finally, Dana denies a command in the migration session. Claude is instructed not to ask the payments session to run it instead, and to route the work back to her. Anything a message does request still faces the receiving session's own permission prompts and rules.